# Comparison: The `write` Tool's Policy and a Custom Tool's Policy

The `anthropic_beta_bedrock_agent` resource in the Anthropic Terraform provider defines a Managed Agents agent on Amazon Bedrock, and permission policies appear at several places in its `tools` list. Two of them are compared here: the policy on `write`, a tool in the `agent_toolset_20260401` toolset, and the policy on a custom tool, which the client runs.

| | `write` tool | Custom tool |
|---|---|---|
| Path | `tools.agent_toolset_20260401.configs.write.permission_policy` | `tools.custom.permission_policy` |
| Optional nested attributes | `always_allow`, `always_ask`, `auto` | `always_allow`, `always_ask`, `auto` |
| Described as | Controls whether tool calls are auto-approved or require confirmation | Evaluated by the server for each call |

The shapes are alike. Under `write`, the schema names the three attributes and lists no fields within any of them.

The custom tool's policy is documented in more detail. It defaults to `always_allow`, and the server's decision on a call is found in `evaluated_permission` on that call's `agent.custom_tool_use` event. One possible decision is deny. In that case the client does not run the tool, the server supplies an error result that closes the call, and the agent continues. Whatever result the client might send for that id has no effect.

Removal of the custom policy is also spelled out. According to the provider's documentation, taking it out resets it to the default everywhere except Amazon Bedrock. On Bedrock the current value stays after removal, though it can be reset when the list entry is edited or moved.